**When a channel may already be set up for Claude Tag**

A Slack channel can become set up for Claude Tag by three routes: in claude.ai, by Claude being used in it for the first time, or by an API request. A script that does not know whether one of these has happened has no need to check first. The setup request answers with the existing channel in every one of those cases, which makes it safe to repeat. That request is the Claude API's beta Set Up Slack Channel call, `POST /v1/organizations/claude_tag/slack_channels`.